Suppose a team switches a Messages API integration from Claude Opus 4.5 to Claude Opus 5.6, changes nothing but the model ID, and starts seeing 400 errors. One possible cause is a leftover sampling setting. Even a default value can be rejected, so the field has to be deleted, not reset. Teams starting from Claude Opus 4.6 or Claude Opus 4.1 face the same break. Guidance for the model moves into prompting, and the fields to search for and remove are `temperature`, `top_p` and `top_k`.